**Q: I assume every migration with the Claude Code Migration Kit has to run the judge-setup prompt. Is that right?**

No, it is conditional. In anthropics/code-migration-kit-with-claude-code, `prompts/00b-judge-setup.md` ("00b — Judge setup") runs after the feasibility gate signs off "migrate" and before Step 1, and only when call #3 of the feasibility report found too few public-surface tests to judge parity between old and new code. The prompt describes that shortfall as the common case.

You skip it in two situations: your existing suite already exercises the public surface, or it already lives in a third language. In either case that suite is your judge, and you carry it into Step 6.